`secure-operations` is an example Claude Code skill whose YAML frontmatter defines a `PreToolUse` hook. The hook matches the `Bash` tool and runs a security validation script before the tool call:

```yaml
---
name: secure-operations
description: Perform operations with security checks
hooks:
  PreToolUse:
    - matcher: "Bash"
      hooks:
        - type: command
          command: '"${CLAUDE_PROJECT_DIR}"/scripts/security-check.sh'
---
```

The placeholder `${CLAUDE_PROJECT_DIR}`, the directory the session started in, is wrapped in double quotes. Being a skill hook, it doesn't run before you or Claude invoke the skill. Subagents use this same format in their frontmatter.